A seat tier is assigned to each user by their organization in Claude for Government, and it decides which models appear in that user's Claude Desktop model picker. The picker is the control that shows the answering model and lets the user switch. Because the list follows the seat tier, a colleague may see a different set of models.